Spotify Ads API Reference is a skill included in the Spotify Ads API plugin on the Claude marketplace. Its description says it should be used when a user makes requests such as "call the Spotify Ads API", "create a Spotify ad campaign", "manage Spotify ads", "pull Spotify ad reports", "set up ad sets or ads" or "upload ad assets". These phrases show the kinds of request the skill is intended for.